Creating a new note, reading an existing one, updating it and deleting it are the four kinds of file operation that a Claude 4 or later model can ask for when it keeps information across conversations. Asking is as far as Claude goes, since execution belongs to the developer's application. This arrangement is called client-side operation, and the Claude API feature built on it is the memory tool.